**Walkthrough: a loan application at Pacific Community Ventures**

Pacific Community Ventures (PCV) is a Bay Area community lender. This walkthrough follows the roles in its lending as Chief Data Officer Sachi Shenoy and CEO and President Bulbul Gupta described them to Anthropic in June 2026, when PCV had been developing a predictive financial model with AI.

1. **The applicant.** PCV's affordable capital and mentorship are for small business owners who are largely lower and moderate income. Gupta said such businesses employ half of working Americans yet are the hardest to reach, since they have no big teams or HR resources and much economic mobility work targets medium and larger firms.

2. **The gap.** A lot of applicants bring sparse financials and no credit history, Shenoy said. What underwriters learn in conversation is the thing they depend on most.

3. **Claude's role.** PCV uses Claude on the qualitative side. It extracts the qualitative signals in the application and quantifies them so the financial model can take them as input.

4. **The model.** The financial model uses a machine learning classifier. Its only training data consists of data points from PCV's own lending history.

5. **The decision.** An underwriter makes the judgment. Shenoy said the model augments underwriters' decisions and never replaces the human, because the decision concerns a person and not a credit score.

Shenoy gave speed as the purpose of the model: "so we can get capital to the small business owners who need it faster." Gupta described the intended outcome as economic mobility for owners and their workers through good quality jobs. Apart from lending, Shenoy said AI supports PCV's impact measurement and management work.